For chat messages, Slack is the server that comes included with the Enterprise Search plugin in the anthropics/knowledge-work-plugins repository. A user whose conversations live in Microsoft Teams or Discord will find those two products listed as other options instead. All three fall under the plugin's chat category, which its files refer to with the placeholder `~~chat`.